A `null` inside a row's `group` object in Claude's beta Usage and Cost Analytics API often means the request never asked to break results down by that dimension. It can also mean the dimension was requested but the row has no value for it; code execution usage, for instance, comes back with a `null` model. The request names the dimensions to populate, five at most, in `group_by[]`, which the Python SDK spells `group_by`:

```python
rows = client.beta.organization.analytics.usage.list(
    starting_at="2026-09-01T00:00:00Z",
    ending_at="2026-09-08T00:00:00Z",
    group_by=["model"],
)
```